**The `server` parameter on `read_skill` and `read_resource`**

The `server` parameter appears on both host tools sketched in SEP-2640 (Model Context Protocol Skills Extension, created 2026-04-23): `read_skill`, which loads a skill, and `read_resource`, which reads an MCP resource. It exists because two connected servers may serve the same URI, such as `skill://refunds/SKILL.md`. This is only one disambiguation strategy. A host application may instead rewrite URIs with a per-server prefix, scope by session, or use whatever else fits its architecture.